**Doesn't a progress update get its own status value? I'm looking for the one to branch on in my Messages API async tools code.**

There isn't a separate one. With async tools on the Claude Messages API, you first answer a slow call with a `tool_result` block whose `status` is `"running"`. A progress update is a later result for that same call with new output, and its `status` is identical.

A branch on `status` alone therefore treats both kinds of result the same way. The code that adds results to `messages` still has to know which kind it is handling, so it needs some other signal. In the sample Python loop based on the tutorial "Build an async tool loop", that code is the `add_results` function, and you add the distinction there when you implement progress updates.